At the start of tuning a Claude-powered app against a fixed eval, it may be unclear which kind of change will pay off. One round might revise the system prompt, another the tool descriptions, and another might adjust `effort`. An example hill-climbing plan varies the lever in this way during its first rounds, and states the intent in its approach paragraph. The purpose is to find where the headroom is.